**Decision guide: export or move your Claude data?**

The right route for getting data out of a Claude account depends on your role and on where the data needs to end up.

**You are a member of a Team or Enterprise organization and want your own chats.** Use "Export data" in Settings > Privacy, on the web app or Claude Desktop. This works only after an Owner or Primary Owner has enabled "Allow members to export their own data"; if the button is absent, check with an owner about that setting. Expect your own chats plus links to artifacts you own. The contents of files you uploaded aren't included, and the artifact links may stop opening for you if you leave the organization.

**You are the Primary Owner.** Your personal settings have no "Export data" button. Go to Organization settings > Data and privacy, where the export covers the entire organization's data.

**You want to carry your history from one personal account to another.** No route exists for this. An export can't be imported into another personal Claude account, and Anthropic doesn't support migrating data between personal accounts.

**You are joining a Team or Enterprise organization from a personal account.** An export isn't needed. Much of your work can be brought directly into the organization's workspace. Two limits apply: not everything moves, and the option is available only if your personal account and your organization use the same email address.